Seed minutes are prior board or committee minutes that the board-minutes skill of Anthropic's claude-for-legal corporate-legal plugin requires. The cold-start interview asks for 5–6 of them, from closed meetings only and nothing currently active, with one full-board set and one committee set if the user has both formats. A user without shareable minutes can add them later by running:

```
/corporate-legal:cold-start-interview --module board
```

If they are still missing, the board-minutes skill prompts for them.